A Safety Case response file is how a platform answers a report of possible misuse under Enterprise Frontier Safeguards (EFS, beta) on Claude Models on Google Cloud (Google managed). The platform first investigates the case, then saves the file in the bucket that holds the case, at `gs://YOUR_BUCKET/review-responses/CASE_ID.json`. `CASE_ID` is the value of the Safety Case's `id`. The response is due within 7 calendar days, after which Anthropic may take action. The Safety Cases API can't be used instead, since it isn't available on this platform.